**Which migration changes won't show up as errors?**

*Our Claude Opus 5.6 tests pass with zero 400s. Can the chat interface still regress silently?*

Yes, progress text and reasoning can disappear from the screen without any error. Claude Opus 5.6 returns empty `thinking` blocks by default, hiding reasoning and progress updates (longer text between tool calls). What you lose depends on your starting model:

- Claude Opus 5, 4.8, 4.7, 4.6, 4.5, 4.1 and Claude Sonnet 5 put all text between tool calls in `text` blocks.
- Claude Sonnet 5.5 with the `between_tools` thinking type gives a summary in each progress update.
- Claude Opus 4.6, 4.5 and 4.1 summarize reasoning by default when thinking is on.

Set `display` inside `thinking` to `"summarized"`, or to `"updates"` (beta, needs the `thinking-display-updates-2026-08-18` header), to receive summaries.